The Merge Organizations invite list on claude.ai shows organizations that a Team or Enterprise organization can invite to its parent organization, where shared single sign-on (SSO) settings live. An organization can be absent for three reasons. The list displays a limited number of results at a time, so searching for a distinctive part of the name helps; search matches organization names, not organization IDs. An organization also doesn't appear if any member has an email address outside the parent's verified domains. Lastly, it may already belong to another parent organization.